A larger-scale run on an expanded test set comes only at the end of skill development, once repeated rounds of drafting, testing and rewriting have produced something satisfactory. Each round runs a few test prompts through Claude with access to the skill, has the user judge the output qualitatively and quantitatively, and revises the skill using that feedback plus any glaring flaws seen in the benchmarks. The whole loop begins by deciding what the skill should do and roughly how, then writing a draft. This is the process set out by `skill-creator`, a skill in Anthropic's anthropics/claude-plugins-official repository.